**I'm new to this. Will the litigation-legal setup pick a risk framework for me if I just accept what it suggests?**

It offers defaults, but it is not meant to make the decision for you. Among the things it does not do, the cold-start-interview skill of the litigation-legal plugin in Anthropic's claude-for-legal repository lists deciding the framework for the user. Its wording is: "Defaults are starting points; the user's judgment is the actual content." The practice profile, the file that the setup interview writes from your answers, is supposed to hold your own positions. Treat each default as something to review and override where your judgment differs.